Which recovery should a shared error handler use? A team behind a hotel housekeeping coordinator on Claude Mythos 5.1 serves most traffic from the Claude API and is adding Foundry. Their handler resends failed conversations with a flag that discards mismatched thinking.

That flag is `thinking.block_binding.prefix_mismatch_behavior: "drop_block"`, a way past the history-editing 400 ("The block is bound to a different conversation"), raised when earlier context changed after a thinking block was produced. It depends on the beta `thinking-binding-controls-2026-08-01`, offered on the Claude API, Claude Platform on AWS, Bedrock and Vertex. Foundry support is unconfirmed, yet Claude Mythos 5.1 enforces the check on every Foundry account.

For Foundry, the handler can use the other remedy: strip the named thinking block and all later ones, then retry once. All thinking blocks must go if the history holds `role: "system"` messages or two same-role messages in a row.